**Generated files and uploaded files in the Claude Files API**

The Files API of the Claude API stores two kinds of file. Some arrive through an upload from your application. Others are produced by skills or by the code execution tool while Claude works on a Messages request. Only the second kind can be downloaded. Each file's metadata tells you which case applies: a file is downloadable when its metadata shows `"downloadable": true`, and asking for the content of a file you uploaded yourself returns a 400 error.

A generated file is identified by a `file_id`, which appears in the `bash_code_execution_tool_result` content block of the Messages response that created the file. With the Python SDK, you pass that ID to the download method and write the result to disk:

```python
file_content = client.files.download(file_id)

file_content.write_to_file("downloaded_file.txt")
```

Media output carries provenance data. On the Claude API, supported image, video and audio files that Claude makes with the code execution tool come with signed C2PA Content Credentials when you download them. Files created by skills are included.

Downloads can also leave an audit record. If your organization has the Compliance API turned on, its Activity Feed logs a content download, the request `GET /v1/files/{file_id}/content`, under the activity type `platform_file_content_downloaded`. Uploads through `POST /v1/files` are logged as `platform_file_uploaded`, and deletions through `DELETE /v1/files/{file_id}` as `platform_file_deleted`. The feed records these operations when they come from the Claude Console, a CLI sign-in or a Developer API key.